**Sending Claude Code telemetry to a gRPC collector**

A gRPC collector listening at `http://localhost:4317` has an address that begins with `http://`. Starting with v2.1.323, Claude Code falls back to `http/protobuf` for any valid `http://` or `https://` OpenTelemetry endpoint when no protocol is given, so leaving the protocol unset selects the wrong format for that collector. The fix is to name gRPC in `OTEL_EXPORTER_OTLP_PROTOCOL`:

```bash
export OTEL_EXPORTER_OTLP_PROTOCOL=grpc
```